After once losing work when several processes wrote to the same file, a build engineer asks how parallel agents can fill in one shared table during a migration. In the gap inventory step of Anthropic's Claude Code Migration Kit, they never contend on one file. When the work fans out, each classifier agent writes its own shard:

```
migration/inventory.<category>.tsv
```

The orchestrator merges the shards at the end. It deduplicates on (file, symbol, source_construct) keys, so a partial write costs nothing on retry, and it sorts the result deterministically. The prompt describes this as the same disk-state pattern as the kit's translation queue. What emerges is the single flat gap inventory, with one row per site, that implementers grep before translating a file.